**Q: I've worked in support, and the hardest part of touching code was never knowing where anything lived. How did Gumroad's support people get around that?**

They used Claude to find the right place. Vatsal Kaushik, from the customer support team at the creator e-commerce platform Gumroad, addressed this in Anthropic's case study on the company, which had chosen Claude 3.5 Sonnet for coding. He said Claude is "quite accurate at locating the appropriate files and sections of the codebase that require editing." Kaushik explained that customer supporters lack the contextual knowledge engineers have when dealing with an evolved codebase, so having Claude point to the files and sections to edit "saves a lot of time" for them.